**Designing a reasoning panel that tolerates late or absent text**

An interface that displays Claude's reasoning from Claude Sonnet 5.6 or Claude Opus 5.6 needs two fallbacks. It needs a waiting state, since in a Claude API stream the thinking text shows up once reasoning is over and cannot be hurried by any request setting. It also needs an empty state, since a block may hold no text although the response completed normally. Both behaviors occur with `display` set to `"summarized"` in `thinking`.